**Google results as structured JSON in Claude Code**

Structured JSON is the format in which a Claude Code agent can receive Google search results when it has the right plugin from the Claude marketplace. The user asks for a Google search on a query, and the agent gets structured results for it. This search ability belongs to the Bright Data plugin, which integrates Bright Data's web infrastructure into Claude Code and also handles page scraping and data extraction.